A Claude Code settings download record notes that Claude Code outside Claude Desktop fetched an organization's settings in a third-party (Desktop 3P) deployment. It contains the member's Claude account ID, the organization's ID and inference provider, the time, the Claude Code version, and fixed labels such as the product name and the plan type. A record doesn't identify the computer. Anthropic keeps it for 365 days.